About ten to fifteen minutes is the time estimate a user hears when the ip-legal setup interview begins. That time covers a few batches of questions followed by a request for existing documents, namely the portfolio list, brand guidelines, cease-and-desist (C&D) template and open source (OSS) policy, so that Claude can extract the practice's positions rather than have them typed again. The estimate is given in the opening script of the `cold-start-interview` skill in Anthropic's claude-for-legal repository.